Showing each Zoom participant in a separate window is not possible with SDK rendering through `ICustomizedVideoContainer`, because its video elements are regions within one container, and that route gives no access to raw video frames either. An app that needs separate participant windows, or that runs computer vision or machine learning on the meeting video, is therefore steered elsewhere by the Meeting SDK (Windows) skill of the Zoom plugin in Anthropic's knowledge-work-plugins repository. Its recommendation for both cases is Self-Rendered: `IZoomSDKRenderer` with raw data.